**`MobileRTCBOCreator` (Zoom iOS Meeting SDK)**

`MobileRTCBOCreator` is the helper that creates breakout rooms, the smaller groups a Zoom host splits a meeting into, in the iOS Meeting SDK. The partner-built Zoom plugin in anthropics/knowledge-work-plugins documents two calls on it in its meeting-sdk breakout rooms reference. `createBreakoutRoom:completion:` takes a number of rooms, and `createBreakoutRoomWithName:completion:` makes a single room with the name given. Each completion block receives an `NSError` that signals failure.

```objc
MobileRTCBOCreator *boCreator = [meetingService getCreatorHelper];

[boCreator createBreakoutRoom:3 completion:^(NSError *error) {
    if (error) {
        NSLog(@"Error: %@", error.localizedDescription);
    } else {
        NSLog(@"Rooms created");
    }
}];
```